When Claude Code's auto mode has blocked several actions and your settings still contain no `autoMode.environment` entries (the list of repos, buckets, and domains its classifier trusts), Claude Code suggests running `/auto-mode-setup` on your behalf as a turn ends. To silence that suggestion without losing the ability to type the command yourself, choose **Don't show again**. The dialog carrying that option is titled "Teach auto mode about your environment?"